`thinking-binding-controls-2026-08-01` is the beta header needed to set `thinking.block_binding.prefix_mismatch_behavior` on the Claude API. It matters for the beta advisor tool, where an executor model consults an advisor model. Removing that tool, or changing its `model`, `max_uses`, `max_tokens` or `caching`, is an edit to `tools` and invalidates thinking blocks already in the history. If the executor model runs the prefix check, a 400 error can follow. Setting the value `"drop_block"` on that request and on every later request in the conversation makes the API drop those thinking blocks.